# Look-alike messages in the Verification Portal

Some messages about linking cloud accounts in Anthropic's Verification Portal for Claude Platform are easy to confuse. One pair has similar wording, and another message calls for a different response depending on when it appears.

## Two kinds of “already linked somewhere else”

| | “This account is already linked somewhere else” | “Claude usage in this subscription is already linked somewhere else” |
| --- | --- | --- |
| Where it appears | When linking an account | After an Azure subscription is verified but not linked |
| Is another attempt useful? | No, because an account can hold only one link at a time | Yes, once, unless your own customers use Claude through your product |
| Next step | See whether another of your organizations has the link, and ask your account team or Anthropic support to move it | Contact your account team if the message returns, or right away if your customers use Claude through your product |

A third Azure message, “This subscription couldn’t be linked”, also follows a successful verification. Give your account team the subscription ID.

## Two moments for “Account limit reached”

**Adding a new account.** Your organization has linked as many accounts as it can on the cloud that you selected. Your account team or Anthropic support handles requests to link more.

**Repairing an existing link.** After a refresh fails with “Couldn’t verify access”, you grant access again through the linking flow. Click **Link account** on the **Linked accounts** page and enter the same account. A Google Cloud project takes its project ID rather than the number listed on the page. Run the displayed setup, click **I’ve granted access**, and click **Verify**. If the limit message interrupts you at **Next**, contact Anthropic support and tell them that the account is already linked.